**Records, tables and retrieval: comparing the tools of the Microsoft Dataverse connector**

The claude.com marketplace lists a Microsoft Dataverse connector with eleven tools, the named actions that an AI assistant can call once it is connected. According to the listing, the connector links AI assistants to Microsoft Dataverse so that they can query, create, update, delete, and search data there, and it can be added to Claude. The listing presents the tools as a single list of names. Sorting those names by the object they mention gives three groups.

| Object in the name | Tools | Count |
|---|---|---|
| Record | `create_record`, `update_record`, `delete_record` | 3 |
| Table | `list_tables`, `describe_table`, `create_table`, `update_table`, `delete_table` | 5 |
| Neither | `read_query`, `search`, `fetch` | 3 |

The record group and the table group share three verbs. Creating appears as `create_record` and `create_table`, updating as `update_record` and `update_table`, and deleting as `delete_record` and `delete_table`. The table group is larger because it also holds `list_tables` and `describe_table`, which have no counterparts named for records. Of all the table tools, `list_tables` is the only one whose name uses the plural.

Each of the five operations in the listing's description can be matched to at least one tool name. The word "query" occurs in `read_query`, the word "search" is itself the name of the `search` tool, and "create", "update" and "delete" each occur in two names. That accounts for eight tools. The other three, `fetch`, `list_tables` and `describe_table`, use verbs that the description does not contain, and they bring the Microsoft Dataverse connector's total to eleven.